A website generator holds each user's connection open, shows a static spinner, and gives up after a short wait. Its developer is about to migrate to Claude Fable 5 and wants to know what should change first.

On Claude Fable 5, hard requests can run for many minutes at higher effort settings, and autonomous runs can last hours. Three things need adjusting before migrating: client timeouts, streaming, and user-facing progress indicators. For this product, that means a timeout that accommodates long turns, streaming handled with those durations in mind, and an indicator that remains useful during a long wait. The harness, the application code that launches and supervises runs, is also worth reconsidering. Instead of blocking until a run finishes, it can check on runs asynchronously, for example through scheduled jobs.